Ingrid coordinates admissions events at a small university. She just got access to Claude, typed one question, received a so-so answer, and closed the window. Coworkers mention features she has never touched, and she would like a guided path from the very beginning.

Claude 101 on Claude Academy is the course for her. It teaches how to use Claude for everyday work and opens with the basics: a first conversation and effective prompting, meaning how to write requests to Claude that work well. From there it extends to projects, artifacts, skills, and connected tools. That range takes Ingrid from her disappointing first attempt to the features her coworkers talk about. She can find Claude 101 among the "Start here" courses in the Claude for higher education collection at https://academy.claude.com/collections/higher-education.